**Progress updates seem like UI-only content. Should I strip those thinking blocks before I send tool results back to Claude?**

Keep them. In a Messages API tool-use loop, send Claude's previous response back whole as the assistant message, with any thinking blocks, then add the user message holding the `tool_result`. A progress update (Claude's short note between tool calls) displays as a summary, and its block gives Claude the full note on the next request. In Python:

```python
messages.append({"role": "assistant", "content": response.content})
messages.append({
    "role": "user",
    "content": [{
        "type": "tool_result",
        "tool_use_id": tool_use_id,
        "content": result,
    }],
})
```

Here `tool_use_id` is the tool call's `id` and `result` is your tool's output. With a supported model such as `claude-opus-5-5`, the next request again needs the `thinking-display-updates-2026-08-18` beta for `display: "updates"`.